Lowering the output limit, shortening the server timeout and restricting a server tool's uses may look like enough to bound a turn, but a turn that keeps resuming can go on adding billed requests. The reason is scope: `max_tokens`, `server_timeout_minutes` and `max_uses` each constrain a single request, while a turn under Resumable Messages (beta) can consist of several. A developer who resumes every pause should therefore total `usage` and stop at a self-chosen limit for the turn.